**Q: I keep pasting call recaps into Claude by hand and it's getting old. Does the Fathom plugin actually claim to get rid of that step?**

Yes, that is one of its stated claims. Fathom's listing in the Claude marketplace on claude.com says: "No copy-pasting summaries. No context switching. Just better outputs, faster." That sentence makes three promises: a user no longer has to paste meeting summaries into a conversation, no longer has to switch context, and gets better results in less time. These are the listing's own claims about the plugin. They rest on the plugin giving access to a user's meeting summaries, transcripts and action items from within Claude, so the material does not have to be carried over by hand.